**Use the same tool that set up access to take it away**

Whatever you used to grant Anthropic access to your Amazon S3 bucket is also what you use to withdraw it. A CloudFormation setup is undone in CloudFormation, a Terraform setup in Terraform, and a setup built with your own tooling by deleting the resources directly. Timing matters: the storage destination must have finished deleting, or your Anthropic account team must have given the instruction. The resources in question are the bucket's IAM roles for Enterprise Frontier Safeguards, a Claude Platform beta.